**Copying `iss` from the projected token**

Look at the claims of an EKS projected service-account token and you will find an `iss` value like `https://oidc.eks.us-west-2.amazonaws.com/id/...`. That string is unique to the cluster, so a registration made for one cluster cannot serve another; each needs its own federation issuer in Workload Identity Federation for the Claude API. Enter the value without alteration as the issuer's `issuer_url`. Since the cluster's JWKS endpoint is public, finish the registration with `"jwks": {"type": "discovery"}`.